Afraid that conversations vanish once an agent stops working, the developer of a knitting-pattern assistant wrote a job that copies each transcript out within minutes of the last reply. The hurry is unnecessary with Claude Managed Agents (beta). A session, one agent instance within an environment, is a stateful resource, and its transcript persists until the developer deletes it. A sweater conversation left idle is still stored, and removing it is a step that the developer has to take.

The same property matters for data retention terms. Sessions are not eligible for zero data retention (ZDR). The one exception is self-hosted Managed Agents under Legacy ZDR. For her app, the copy job can run whenever convenient, and a deletion routine is what clears out transcripts she no longer wants stored.